**`type` is `text_editor_20250728`, so is `name` just `text_editor`?**

*I guessed from the shell tool, where both fields say bash. Claude API, raw JSON.*

The guess holds for the shell tool only. These two tools are Anthropic-defined and client-side, meaning that Anthropic fixes the definition and your code executes the calls. Each has a set pairing of `type` and `name`:

```json
[
  {"type": "bash_20250124", "name": "bash"},
  {"type": "text_editor_20250728", "name": "str_replace_based_edit_tool"}
]
```

The bash tool, for shell commands, pairs `bash_20250124` with `bash`. The text editor tool, for viewing and changing files, pairs `text_editor_20250728` with `str_replace_based_edit_tool`. Neither declaration takes an `input_schema`, because the model already has the input schema built in.